Claude Fable 5.1 charges $0.25 per million tokens (MTok) for a prompt cache read, $12.50 / MTok for a 5m cache write and $20 / MTok for a 1h cache write, and the Batch API takes 50% off its input and output prices. Those caching figures belong to this model. Cache read prices differ between models, so they should not be assumed for another one. Someone comparing models can find the full price list, batch discounts and prompt caching rates included, on the Claude Platform Pricing page at https://platform.claude.com/docs/en/about-claude/pricing.